The `created_at` window offers a way around the retention overrides 503 on the Compliance API endpoint that lists local sessions (sessions run on users' machines). Narrow the window until the request succeeds, then export the range you skipped separately on a later run. The alternative is to retry later and start the listing over without the `page` parameter. Either choice avoids holding the walk open for an error that can persist for an extended period.